**Sessions work, but `memory_stores` calls come back 400. Where do I look?**

*I'm using the Anthropic SDK with Claude Managed Agents. I pass `managed-agents-2026-04-01` explicitly on each call because I like seeing it in the code. Only `client.beta.memory_stores.*` complains.*

Look at that explicit header first, because it is a known cause of this error. The SDK already sets `agent-memory-2026-07-22` on every `client.beta.memory_stores.*` call. Adding `managed-agents-2026-04-01` by hand puts both beta headers on the request, and a memory store request carrying both returns a 400.

Remove your value from the memory store calls and let the SDK supply its own. Your session calls don't need it written out either: Managed Agents is in beta, and the SDK adds `managed-agents-2026-04-01` to `client.beta.sessions.*` calls automatically.